After an inquiry into bullying at a call center, the company's lawyer has a jumble of next steps in her notes: a warning for one team lead, a vague reporting rule that needs fixing, and a witness lead nobody finished chasing.

The Recommendations section of the memo template in the internal-investigation skill, in the employment-legal plugin of Anthropic's claude-for-legal repository, sorts these by action type. Disciplinary action, if any, must state the basis and not just the outcome, so the warning comes with its reason. Policy or process changes apply if a gap in policies contributed, which covers the reporting rule. Training is listed if indicated. Further investigation captures threads not fully resolved, such as the unfinished lead. Monitoring records any follow-up needed.